Between customer calls, a solutions consultant works on a demo app in Claude Code, which her company runs through a cloud provider. Calls last twenty minutes, and each return begins with a long wait while the whole conversation is reprocessed.

On a cloud provider or an API key, Claude Code's prompt cache defaults to a five-minute time to live (TTL), so her cached context expires during every call. The fix is to set `promptCacheTtl` to `1h`, which gives the main conversation a one-hour cache. The setting requires Claude Code v2.1.242 or later, and one-hour cache writes are charged at a higher rate.

The change reaches only the main conversation. Requests outside it, such as subagents and compaction, keep the five-minute default until she chooses a TTL for them too, with `subagentPromptCacheTtl`. On Amazon Bedrock, one-hour availability varies by model.